Input types and result types are imported from different modules when you write a Python driver for Claude's browser use tool with the beta SDK toolset. The argument a click action receives, `BetaBrowserLeftClickInput`, is in `anthropic.types.beta`. What actions return (`BetaBrowserNavigateResult`, `BetaScreenshotResult`), the state report type `BetaBrowserState`, and the context types `BetaToolsetCallContext` and `BetaURLContext` sit next to the base class `BetaAbstractBrowserToolset20260801` in `anthropic.tools.browser`. The error that a URL policy raises to refuse an address has its own line:

```python
from anthropic.tools import ToolError
```